The Rill plugin's Claude marketplace listing suggests four example prompts for invoking its skills on the Rill business intelligence platform directly. They are "Create a metrics view for my orders table with revenue and customer count measures", "Build a canvas dashboard summarizing sales by region", "Add an incremental model that ingests data from S3", and "Profile the columns in my events model and suggest dimensions".